Comparing several legal documents is easier when each one is summarized in the same layout, and dense legal wording or technical jargon becomes more approachable when presented in a clear, predictable structure. To get these gains in comparison, readability, and comprehension, a developer can give Claude a predetermined format. Claude then generates structured, standardized legal summaries that follow that format from one document to the next.